The global regulatory lead at a device manufacturer reads only English, yet her company is weighing launches in East Asia and South America. Local rules and review documents in Japanese, Chinese, Korean or Portuguese slow her team down at every step.

Rhizome AI, a regulatory research plugin in the Claude Marketplace, offers a wider tier that fits this problem. Its listing says that Enterprise accounts "can also search 50+ more databases, all translated to English." Among them are the databases of Japan's PMDA, China's NMPA/CDE, South Korea's MFDS, Brazil's ANVISA and Taiwan's TFDA/CDE. The condition matters: the listing ties these translated databases to Enterprise accounts, separate from the main datasets covering the FDA, EMA and others. Before counting on Asian or Brazilian coverage, she needs to confirm that her company's Rhizome AI account is an Enterprise one.